Whatever permission policy a tool has in Claude Managed Agents, your client finds the result of the check on the tool-use event itself. That holds for prebuilt tools (`agent.tool_use`), for tools from MCP servers (`agent.mcp_tool_use`) and for your own custom tools (`agent.custom_tool_use`). The result is `"allow"`, `"ask"` or `"deny"`, and the field that holds it is `evaluated_permission`. Handle a missing value when you process `agent.custom_tool_use`, because the field is absent on some of those events.